A database-migration agent on Claude Opus 5.6 builds up a very long history. Its developer wrote a function that summarizes older turns and keeps the latest ones, but requests then fail with a 400 error.

The summary rewrote earlier messages, which fails the Claude API's prefix check. On models with preserved thinking, including Claude Opus 5.6, `system`, `tools`, and earlier messages must match what was recorded when each thinking block was produced.

Letting the API do the shrinking avoids this, because the check compares what you sent rather than what Claude read. Context editing and compaction at a token threshold change only what Claude reads, so they never count as changes. On-demand compaction falls outside that rule and has its own conditions for kept thinking to stay valid. If the home-made summary has to stay, the alternative is to remove the kept turns' thinking.